**One shared "communication" clause across three models**

*Our team runs Claude Opus 5, Claude Fable 5.1 and Claude Fable 5.2 through the Claude API. I assumed they'd all talk the same way, so one paragraph about style should cover them. Right?*

Not quite. Claude's latest models share a generally concise style, but these three depart from it in different ways, and each needs its own adjustment.

- **Claude Opus 5:** its default user-facing answers can run long, so ask directly for conciseness.
- **Claude Fable 5.1:** it tends to write few progress updates in long tool-calling turns. Take out anything that holds updates back, then request them.
- **Claude Fable 5.2:** it sometimes writes few updates and might begin its first tool call unannounced. Request an opening line and regular updates.

Each model's own prompting guide has the details.